**`settings.environment_id: names no environment the organization can use`, on a brand-new channel. Is my Slack channel ID wrong?**

The trouble is the environment setting. If `error.details.error_code` is `slack_channel_set_up_environment_not_found`, the Claude Tag API set the channel up but then didn't find the environment you named, and it returned status `404`. The channel stays set up with nothing stored, and its ID is in `error.details.slack_channel_id`.

Correct the `environment_id` setting so that it names an environment your organization can use. After that, either change the channel's settings or send the setup request again. The Claude Tag API is in beta, is available to Claude Enterprise organizations only, and needs the header `anthropic-beta: experimental-claude-tag-2026-10-21`.